**Glossary of Claude Duet terms**

These entries describe Claude Duet, Anthropic's standalone proactive agent for work, as released on December 10, 2026 with Claude Opus 5.5 as its default model.

**Morning brief.** This is a short message that Claude Duet sends every morning. It may include the user's priorities, updates from overnight, and preparation for the day's meetings, such as a proposal to read, who will be on the calls, and a recap of recent discussions.

**Calendar conflict flags.** Claude Duet points out clashes ahead of time and offers to make adjustments.

**Daytime updates.** As the day goes on, Claude Duet tells the user what is urgent and what can wait.

**Channels.** These are where the user talks about the work with Claude.

**Tasks tab.** All of Claude Duet's active, saved, and past tasks are gathered here. Where channels are for discussion, Tasks act as a shared to-do list between the user and Claude, used to see what is in progress and to steer the work.

**Projects and Claude Code sessions.** Either one can be started from the Claude Duet app, and the user chooses what it can read and act on.

**Permission card.** Claude Duet can message the user's Claude Code sessions and projects without one of these appearing each time.

**Auto mode.** It checks each of the messages that Claude Duet sends to those sessions and projects.

**Significant requests.** Claude is designed to still ask the user about these, even though a permission card is not needed for every message.